**Building an "Open in Claude Cowork" button**

For a tool that should hand work to Claude Cowork, a single link can start a new session in Claude Desktop with the request already in the composer. Claude Desktop handles such `claude://` deep links on macOS, Windows, and Linux. The request travels URL-encoded in the optional `q` parameter, which is truncated at about 14,000 characters, and a folder or file can go along with it. Folders need the user's confirmation first. The button's target is `claude://cowork/new`:

```
claude://cowork/new?q=Draft%20the%20Q2%20update&folder=%2FUsers%2Fme%2Fdocs&file=%2FUsers%2Fme%2Fdocs%2Fnotes.md
```